**All I care about is meeting status changes in my Zoom Meeting SDK Linux app. Which other methods does the Zoom plugin's meeting listener stub out?**

Four of them. `MeetingServiceEventListener`, in the Meeting SDK Linux reference of the partner-built Zoom plugin (anthropics/knowledge-work-plugins), overrides these `IMeetingServiceEvent` methods with empty bodies: `onMeetingStatisticsWarningNotification`, `onMeetingParameterNotification`, `onSuspendParticipantsActivities` and `onAICompanionActiveChangeNotice(bool isActive)`. The reference's compilation tips say to implement all of an interface's pure virtual methods, even with empty bodies, or you get "invalid new-expression of abstract class type" errors. Methods may vary by SDK version, so check the SDK header for the complete interface.

```cpp
void onMeetingStatisticsWarningNotification(StatisticsWarningType type) override {}
void onMeetingParameterNotification(const MeetingParameter* param) override {}
void onSuspendParticipantsActivities() override {}
void onAICompanionActiveChangeNotice(bool isActive) override {}
```